Field engineers at an energy company report being asked to approve a script for a remote server, while office staff with the same server saw no such request. Their administrator wants to know why.

In Claude Desktop on 3P (third-party), `oauth.clientSecretHelper`, the script that prints an OAuth client secret for a `managedMcpServers` entry, is marked as requiring consent. A value delivered by a bootstrap server, a server that returns configuration to the app, applies only after the user approves it. The exception is when machine-scoped device management set that server's address. The `trustBootstrapDelivery` key overrides this default.

A value set in an MDM profile, the local configuration file or the Enterprise Admin Console needs no approval. The administrator checks how each group receives the value and what set the bootstrap server's address on their devices.